The `ANTHROPIC_DEFAULT_*_MODEL` environment variables pin model versions for Claude Code on Amazon Bedrock. Each one takes a specific Amazon Bedrock model ID and fixes what the matching alias resolves to. This Bash or Zsh example pins the Opus, Sonnet and Haiku aliases:

```bash
export ANTHROPIC_DEFAULT_OPUS_MODEL='us.anthropic.claude-opus-4-8'
export ANTHROPIC_DEFAULT_SONNET_MODEL='us.anthropic.claude-sonnet-4-6'
export ANTHROPIC_DEFAULT_HAIKU_MODEL='us.anthropic.claude-haiku-4-5-20251001-v1:0'
```

All three IDs carry the `us.` cross-region inference profile prefix, which you adjust for another region prefix or for application inference profiles.